Two engineers at a bike-share operator disagree about why repair tickets were grouped by dock instead of by fault. One pastes the plan that the agent printed on request and calls it proof of what executed.

The printout is weaker evidence than that. In Claude Managed Agents (beta), the Claude API returns a dynamic workflow, the plan an agent writes for a workflow run, on no stream or endpoint. When asked in a paid turn, the agent writes the workflow out again from its own context. What comes back is therefore the agent's copy and not a record of what ran.

The engineer should label it as a copy when sharing it and compare its phase names with the `workflow_run.created` event of that same run, which cuts names to 64 characters. If the names disagree, the two should argue from the run's events and threads instead.